Marta, a freelance translator, signed up for Claude Pro on her iPhone during a train ride months ago. Her big contract has wrapped up, and she now sits at her laptop wondering where to stop the payments.

A Claude Pro, Max, or Ultra subscription can be cancelled at any time, but the cancellation has to follow the steps for the platform where the person signed up. The three routes are the web version of Claude or Claude Desktop, Claude for iOS, and Claude for Android. Because Marta subscribed through Claude for iOS, she cancels there: she opens the side menu, taps the gear or her initials at the bottom, taps "Billing," selects "Manage subscription," and follows the prompts. Had she signed up at claude.ai, she would use the "Cancel" button under Settings > Billing instead.